**Showing a subagent's text live in Claude Managed Agents**

An interface that displays a subagent's words while they're being generated can't get them from the session-level stream of a Claude Managed Agents (beta) session. Opting in to previews there doesn't help, since each connection is limited to previews of the one thread it reads. Open the subagent's own thread stream instead, at `/v1/sessions/{session_id}/threads/{thread_id}/stream`, and request previews on it. The parameter is the same one used at session level: `event_deltas[]`.